Color-coding a timeline is the task for a developer at a staffing agency: one color for things tied to a person, another for things tied to a business unit. Guessing from event names puts single sign-on logins in the wrong bucket.

The Compliance API Activity Feed on Claude Platform has a fixed list of account-level types, which belong to a member's account and have a `null` `organization_id`:

- Email link or social sign-in: `magic_link_login_succeeded`, `social_login_succeeded`
- Sign-out and account deletion: `user_logged_out`, `account_deleted`
- Trusted devices: `trusted_device_enrolled`, `trusted_device_credential_rotated`, `trusted_device_revoked`
- Step-up verification: `step_up_authentication_succeeded`, `step_up_authentication_failed`, `step_up_credential_enrolled`
- Personal settings: `claude_user_settings_updated`

SSO sign-ins (`sso_login_*`) are not on the list. A `claude_user_settings_updated` activity that has an `organization_id` belongs to that organization instead. Account-level activities are recorded only for members on domains that the parent organization has verified.